**Agent Sandbox controller and Claude Managed Agents**

The Agent Sandbox controller, from the kubernetes-sigs/agent-sandbox project, manages the pods when the self-hosted sandboxes of Claude Managed Agents (CMA) run on a Kubernetes cluster. Each Claude Managed Agents session gets one pod, and that pod runs under gVisor, a sandboxed container runtime. Anthropic's recipe for this setup pairs the controller with a Helm chart named `cma-sandboxes`.